**Q: First time scripting Workspace creation with the Claude API. What's the bare minimum I have to send, and can the name be any length?**

Only `name` is required in the body of `POST /v1/organizations/workspaces`, the Create Workspace endpoint. It is a string of at least 1 character and at most 255 characters, so an empty name is not valid. This body is complete:

```json
{
  "name": "Search Team"
}
```

Five other parameters are optional: `data_residency` (storage region and inference geo settings), `display_color` (the color shown in the Anthropic Console), `external_key_id` (a customer-managed encryption key configuration), `tags` (your own string key-value pairs) and `user_profile_id` (a user profile to attach to the Workspace).